**How worried should I be about `../` in an Agent Skill?**

*Found a path with `../` in a Skill under review. Severity?*

Medium. It falls under filesystem access scope in the enterprise risk tier assessment for Agent Skills, and the concern is that the Skill might access data it was not meant to. Three patterns belong to this indicator:

- paths that point outside the Skill directory
- broad glob patterns (wildcards that match many files)
- path traversal, which is your `../` case

Medium sits below the High rating given to things like code execution and network access, but it is still evaluated before approval. Also check whether the same Skill uses network tools, because file-read and network tools together carry a combined risk.